# Design note: preparing a Java project for the Claude API

**Prerequisites.** The Claude API Java quickstart calls for a JDK at version 25 or later, plus one build tool on the `PATH`, either Gradle or Maven.

**Layout.** The program lives in `QuickStart.java`, placed in the project's Java source directory, which is usually `src/main/java/`. One command creates the tree:

```bash
mkdir -p claude-quickstart/src/main/java && cd claude-quickstart
```

**Dependency.** The Anthropic Java SDK is published on Maven Central as `com.anthropic:anthropic-java`. The build files below use version 3.27.0, as the quickstart does; Maven Central lists the current version.

A Gradle project declares it in `build.gradle.kts`:

```kotlin
plugins {
    application
}

repositories {
    mavenCentral()
}

java {
    toolchain {
        languageVersion = JavaLanguageVersion.of(25)
    }
}

dependencies {
    implementation("com.anthropic:anthropic-java:3.27.0")
}

application {
    mainClass = "QuickStart"
}
```

A Maven project puts this entry in the `dependencies` element of `pom.xml`, and sets `maven.compiler.release` to 25 among its properties:

```xml
<dependency>
  <groupId>com.anthropic</groupId>
  <artifactId>anthropic-java</artifactId>
  <version>3.27.0</version>
</dependency>
```

**Contrast with two other SDKs.** Teams that also work in C# or Go add the SDK there with a single command instead of a hand-written build file. In a project made by `dotnet new console -n ClaudeQuickstart`, the command `dotnet add package Anthropic` brings in the C# SDK, which code imports through `using Anthropic;` and `using Anthropic.Models.Messages;` and which runs under `dotnet run`. In a module made by `go mod init claude-quickstart`, the command `go get github.com/anthropics/anthropic-sdk-go/v2` fetches the Go SDK. Its import uses the identical path, its package name is `anthropic`, and `go run .` executes `main.go`.